# Worked example: failures that explain themselves in Claude Code 2.1.334

Consider an administrator who runs the Claude apps gateway and maintains managed hooks, working through one afternoon on Claude Code 2.1.334.

She edits the gateway config file and checks it without starting the gateway:

```bash
claude gateway --config <file> --check config
```

Next she starts the gateway. Had a managed policy been bad, the start would have reported it before connecting to Postgres. What she gets instead is a startup warning that a managed MCP server holds a `${...}` placeholder that Claude Code would send as written.

Later Postgres goes down briefly. The logs carry fewer warnings about it than earlier versions would have written, and the same holds when an upstream is down. A client that disconnects before its reply starts adds no warning. Looking at audit rows, she finds the model recorded for some of the refused requests.

A developer then reports an error involving a managed `PostToolUse` hook that rewrites a tool's output. In 2.1.334, when a tool can't use such a rewrite, Claude gets an error that says so. The fix is to make the hook return the tool's own output shape, which keeps the rewrite.

Finally, a designer's `/design-sync` fails to publish the team's design system to Claude. The command now states why the session can't publish. Telemetry being off is no longer the obstacle, because `/design-sync` publishes with telemetry off too.